**Q: I saw Claude Opus 4.5 marked deprecated in Microsoft Foundry. Whose calendar do I plan around, Anthropic's or Foundry's?**

Begin with Anthropic's. The dates on its Model deprecations page apply to Claude in Microsoft Foundry, and that same page defines lifecycle terms such as Deprecated and Retired.

There is one exception to check. Foundry can have its own date for a particular model, and when it does, Anthropic's Deprecation history lists that date. So for Claude Opus 4.5 (`claude-opus-4-5`), or any other model you have deployed on Foundry, look in Deprecation history for a Foundry-specific date, and rely on the general date if none appears.